If a small group manages your Security posture attestations, edits by anyone else are worth seeing, including an attestation that was merely saved again or cleared, as well as one recorded or changed. The query below reads stored Compliance API Activity Feed activities and fires for every actor that is neither a `system_actor` nor a `user_actor` on your list. That list lives in your SIEM (security information and event management system), and the sample calls it `allowed_user_ids`.

```sql
type == "org_security_control_attestation_updated"
AND actor.type != "system_actor"
AND NOT (actor.type == "user_actor" AND actor.user_id IN allowed_user_ids)
```